When an app built on the Zoom Video SDK for Linux needs a graphical user interface, a developer can begin from a template for one of two UI frameworks, Qt or GTK. The video-sdk/linux skill in the partner-built Zoom plugin for Claude recommends the Qt option. Both repositories sit under the GitHub account tanchunsiong: github.com/tanchunsiong/videosdk-linux-qt-quickstart for Qt and github.com/tanchunsiong/videosdk-linux-gtk-quickstart for GTK.